After an authorization server turns down an MCP (Model Context Protocol) client's registration, the client MAY try again in one of two ways. It can change its redirect URIs so they meet what the server requires for the declared application type, or it can adjust the declared type itself through the `application_type` parameter, whose recommended values are `"native"` and `"web"`. These retry options belong to Dynamic Client Registration, which MCP deprecated as of protocol version `2026-07-28`.